Before writing any tooling, Lakshmi wants to try the smallest possible terminal command that gives her deployment bot an identity of its own in her organization.

Create Service Account in the Claude API needs only a `name` in the body, so the curl call is short:

```bash
curl https://api.anthropic.com/v1/organizations/service_accounts \
    -H 'Content-Type: application/json' \
    -H 'anthropic-version: 2026-10-21' \
    -H "Authorization: Bearer $ANTHROPIC_API_KEY" \
    -d '{
          "name": "ci-deploy-bot"
        }'
```

The variable name can mislead. Although it reads `$ANTHROPIC_API_KEY`, the Bearer value has to be an OAuth access token with the `org:admin` scope, from `ant auth login --scope org:admin` or a workload identity federation rule. An Admin API key is not accepted. The `anthropic-version` header is optional. Because Lakshmi sets no `organization_role`, the new service account gets the default role, `developer`.